**Which tools should keep `strict: true` after a compilation error?**

*I treated strict mode as a best practice and switched it on for every tool in my Claude API request, even a one-argument weather lookup. Now the API says `Schema is too complex for compilation.` Was that wrong?*

Blanket strictness is the first thing to undo. Strict tool use (`strict: true`) holds a tool's input to its schema, and when a request returns that error or hits the structured outputs complexity limits, the first strategy to try is marking only critical tools as strict. Keep the flag on tools where a schema violation causes real problems, such as one that updates an order. For simpler tools like your weather lookup, drop it and rely on Claude's natural adherence to the schema.